Priya runs operations at a design agency on Claude's Team plan, and her brother administers Claude Enterprise for an organization set up with HIPAA readiness. She tells him that passing a custom workflow to a coworker worked from day one, while his staff can't find the option anywhere.

Different defaults explain the gap. Skills give Claude specialized knowledge and workflows, and the Skill sharing toggle controls whether members can share them with colleagues. That toggle starts on for Team plans, and also for Enterprise plans that haven't set a skills preference. Organizations with HIPAA readiness or other regulated configurations start with both skills and skill sharing off.

The off state is only a default, and an admin can enable both. The sharing toggles are in Organization settings > Skills, where an owner turns them on. Skills also require code execution to be enabled.